If a user picks both "Introduction" and "Conclusion" for one of Claude's clarifying questions, a Claude Agent SDK app may report the pair as `["Introduction", "Conclusion"]` or as `"Introduction, Conclusion"`, with a comma and a space between labels. Either one goes under the question's text in the `answers` object that the callback returns for an `AskUserQuestion` question with `multiSelect` set to `true`. A Python example using the array:

```python
return PermissionResultAllow(
    updated_input={
        "questions": input_data.get("questions", []),
        "answers": {
            "Which sections should I include?": ["Introduction", "Conclusion"],
        },
    }
)
```